**Can I create or edit RBAC roles from the Anthropic Rust SDK?**

*I want to script our organization's role setup in Rust. Where is the create call for roles?*

There isn't one. In the Anthropic Rust SDK, RBAC (role-based access control) roles are reached through `client.organization().rbac_roles()`, and that resource only reads. It has two methods:

- `retrieve(RbacRoleRetrieveParams)` sends `GET /v1/organizations/rbac_roles/{rbac_role_id}`, and awaiting it returns one `RbacRole`.
- `list(RbacRoleListParams)` sends `GET /v1/organizations/rbac_roles`, and awaiting it returns `Page<RbacRole>`.

No `create`, `update` or `delete` method exists on `rbac_roles()`, so a Rust script can enumerate the organization's roles or fetch one by its ID, but it cannot add, change or remove a role through this resource.